**Questions and Answers: "Mastering Async Agents: Production Insights from Cognition Labs"**

*Who presents this webinar, and how is it offered?*
Cognition and Anthropic present it jointly, and it is offered on demand. The featured speakers are Walden Yan, co-founder at Cognition, and Jeremy Hadfield, who works in Applied AI at Anthropic.

*What does Cognition do with Claude?*
The webinar page states that Cognition, which makes the AI Software Engineer called Devin, uses Claude to deploy agents that work independently on complex tasks. These are the async (asynchronous) agents of the title.

*How does the developer's role change?*
As the webinar page describes it, agents that work independently make new workflows possible. In those workflows developers become supervisors rather than hands-on coders.

*Is the session conceptual or practical?*
It is billed as a technical deep dive that goes beyond theory. Viewers are shown real implementations, architectural decisions and practical learnings that come from building production async agent systems.

*What do the demos show?*
The practical implementation guidance takes the form of real demos. They cover three things for async agents: task definition, collaboration patterns and monitoring.

*Does it draw on production experience?*
Yes. One of the listed topics is usage patterns and best practices, presented as lessons learned from production deployments.